**What do I pay when a refusal fallback kicks in?**

*We use the beta `fallbacks` parameter with `claude-fable-5-2`. If it starts answering, declines partway, and another model finishes, I assume the declined part is free and the rest is charged at Fable prices?*

Neither assumption holds. With server-side refusal fallbacks in the Claude API, where a declined request is re-run on a fallback model in the same call, a mid-stream decline is billed at normal rates. The rescue, meaning the fallback model's run, is billed at that model's own rates. So with `fallbacks: [{ model: "claude-opus-4-8" }]`, the rescue is charged at `claude-opus-4-8` rates. Cache repricing is applied automatically. A decline that happens before any output is a separate case, covered under "How refusals are billed" at https://platform.claude.com/docs/en/build-with-claude/refusals-and-fallback#how-refusals-are-billed.